**Q: Curious what self-hosted Claude Managed Agents announces about itself in HTTP requests. Does it reveal its version, and does anyone use that?**

It does. Every model call and every request to list models has a `User-Agent` header that names the server software and its version. Where that header reaches Anthropic, such as on calls to the Claude API and to Microsoft Foundry, Anthropic can use it to count usage of self-hosted Managed Agents.

The header alone doesn't identify your deployment. That doesn't make the call anonymous, though: on calls to the Claude API, the server's credential identifies your organization.